**Q: I want tool calls from the Claude API to match the definitions I wrote. Is there a switch, and can I loop over my whole tools array and set it everywhere?**

The switch is `strict`, the property behind strict tool use. Setting `strict: true` on a tool definition makes tool names and inputs follow your tool definitions.

A blanket loop can break your request, because four tools don't support it:

- `mcp_toolset` (the MCP connector)
- `computer_toolset_20260801` (computer use)
- `browser_toolset_20260801` (browser use)
- the wait tool, `wait_20261101`

All other tools support `strict`, including user-defined ones. Your loop also needs to respect one combination rule: a user-defined tool with `strict: true` can't name a code execution caller, such as `"code_execution_20260120"`, in its `allowed_callers` array.